**Picked the wrong EFS guide for Bedrock?**

*I opened the setup page for Enterprise Frontier Safeguards on Amazon Bedrock, but our goal is to make EFS available to the companies that buy from us. Am I in the right place?*

You want a different page. The Bedrock setup page addresses organizations that use Enterprise Frontier Safeguards (EFS) themselves, and it points them to AWS for access and setup. A company that provides EFS to its own customers follows "Offer Enterprise Frontier Safeguards on Amazon Bedrock" in its place. Choose by asking who EFS is for: your own organization's use goes with the setup page, and offering it to customers goes with the "Offer" page. Note that EFS on Bedrock is in beta.